Social planning, contacts, conversations, calendars and deals are the five areas covered by one MakeBox plugin for Claude. The plugin works by connecting a CRM location, where CRM stands for customer relationship management, and that location must be authorized. In the Claude marketplace it appears under the name AI Social Hub by MakeBox.